**Q: I've been in standards work for years and people often mention roadmaps. May I tell an MCP interest group when our product launches and which customers we're targeting?**

Leave both out. In Model Context Protocol (MCP) Project Meetings, which are project-related or sponsored meetings, conference calls and other forums, the MCP Antitrust Policy prohibits discussing or exchanging information, in fact or appearance, about individual companies' plans for particular products. That covers plans for design, characteristics, production, distribution, marketing or introduction dates, and it includes proposed territories or customers. Your launch date is an introduction date, and your target list is a set of proposed customers. Confidential or otherwise sensitive business plans or strategy are also prohibited topics. The policy applies to interest groups by name, so yours is covered.